A computer science student is writing a hobby client and keeps inventing his own wrapper for each chat turn, with keys like `speaker` and `body`. He wants the shape that other implementations expect.

In the Model Context Protocol (MCP) schema, version 2026-07-28, that shape is `SamplingMessage`, which describes a message issued to an LLM API or received from one. It belongs to the `sampling/createMessage` method and has three fields:

```
interface SamplingMessage {
  role: Role;
  content: SamplingMessageContentBlock | SamplingMessageContentBlock[];
  _meta?: MetaObject;
}
```

Both `role` and `content` are required, so his `speaker` becomes `role` and his `body` becomes `content`. The `_meta` field, of type `MetaObject`, is optional and can be left out. He should know that `SamplingMessage` is deprecated as of protocol version 2026-07-28 (SEP-2577), though it remains in the specification for at least twelve months.